**Session expired while my user was on the Claude approval screen, adding Sign in with Claude to their existing account. I saved the account ID earlier. Just finish the link with that?**

No. The saved ID is there to be compared with the live session, and here the comparison fails. In Sign in with Claude (beta), Step 3 is where you exchange the callback's one-time code for an ID token. Before that step, confirm that the account you stored is still the one logged in to this browser's session.

Two outcomes end the attempt: nobody is logged in, as in your case, or a different account is. In either one, leave the code unexchanged and redirect to an error page.